The chief executive of a growing startup is deciding between buying the most advanced AI available and spending on the basics of her security program. She assumes the strongest AI wins. Anthropic's guide "Zero Trust for AI agents" holds that the organizations best positioned for AI-accelerated threats will not necessarily be those with the most advanced AI. It names two traits instead. The first is fundamentals strong enough that AI-assisted scanning finds fewer bugs in the first place. The second is agent deployments that were "architected for breach from day one," meaning designed from the start with a breach in mind. Applied to her choice, the guide's view puts weight on sound basics and on how her agents are designed before launch.